Referent is a plugin listed in the Claude marketplace at claude.com/marketplace/plugins/referent. Its listing describes it as a "Legal AI Native CRM for law firms," where CRM stands for customer relationship management. The plugin's job is to connect Claude to a firm's Referent workspace, and it makes that connection over MCP, the Model Context Protocol.